**New to Claude's browser use tool. One response came back with several browser actions in it. Is the order up to me, the way it is for tools I define myself?**

Not for this tool. With your own custom tools, the Claude API lets you choose concurrent or sequential execution. The browser use tool and the computer use tool are stricter. When Claude returns several of their member tool calls in one turn, known as a batch action, you are required to run them sequentially, in the order they appear, and to stop at the first failure.

Calls that you skip still need an answer: return a `tool_result` with `is_error: true` for each one that wasn't run. Each of the two tools defines the exact text to return for skipped calls, so use that text instead of writing your own.